**Spinner tip and Discover-tab pin for relevant plugins**

The spinner tip and the Discover-tab pin are two ways Claude Code surfaces a marketplace plugin when one of its relevance signals (patterns tested against the session) matches and the plugin isn't already installed. The spinner tip is a message containing the `/plugin install` command, shown below the spinner while Claude is responding. The pin places the plugin at the top of the list in the `/plugin` Discover tab. Both are only suggestions, because Claude Code doesn't install the plugin automatically. Terminal users see suggestions only from allowlisted marketplaces.